**A cleanup script stripped a mandatory tag from several Claude projects. In claude.ai I can't even clear that field, so how did it get through?**

The two routes follow different rules. When your organization requires a tag key on newly created projects, people in claude.ai can change its value but can't remove it. An Admin API key with the project tag scopes isn't held to that limit and can remove the value.

The Claude Admin API's project tag endpoints (beta) also don't say which tag keys are required, so the script couldn't have learned that from a response. If certain tags must survive cleanup, give the script its own list of tag keys to leave alone.